**A conversation about a nightly agent on a self-hosted environment**

Priya wanted her Claude Managed Agents agent to summarize build results every night without anyone starting it. Tom suggested a scheduled deployment, the beta feature in which the agent starts its own sessions on a recurring cron schedule.

"I began filling in the deployment form in the Claude Console," Priya said. "Our environment is self-hosted, and I see no way to add the memory store."

"The Console form doesn't currently offer memory stores for self-hosted environments," Tom replied. "The combination itself is supported. Attach the store through the Deployments API or the SDK."

"Can I attach our GitHub repository the same way?"

"No, that limit isn't about the form. A `github_repository` resource needs a cloud environment, and so does a `file` resource. A self-hosted deployment can't take either."

Priya asked which parts she couldn't skip. Tom listed the agent configuration, the environment configuration, at least one initial event, and the `schedule`. Files, GitHub, memory stores, and vaults are optional additions.

"What happens to the transcripts from all those nightly runs?"

"Sessions are stateful resources, so each transcript stays until you delete it. Scheduled deployments aren't eligible for zero data retention, or ZDR. The one exception is self-hosted Managed Agents under Legacy ZDR."

"And checking what ran last week?"

"The Deployments API lets you inspect the run history as well as create and manage the deployment."